**Q: Our asserted claim has a "means for" limitation. How is Claude supposed to chart that under `/claim-chart`?**

The claude-for-legal `/claim-chart` skill treats every "means for [function]" term, and every non-structural functional term, as means-plus-function language under §112(f). The skill gives the scope of such a term as the structure disclosed in the patent's specification plus equivalents. Claude is told to cite the corresponding structure by column and line. If the specification fails to disclose structure for the function, Claude is to flag the element `indefinite-112f`. This handling is part of parsing the claims in patent mode.